After importing a supplier file, a procurement clerk sees accented names turned into gibberish and apostrophes replaced by strings of symbols. Several calculated cells show codes that start with a hash sign instead of figures.

These are two separate categories in the clean-data-xls skill, which is part of the financial-analysis plugin in Anthropic's anthropics/financial-services repository. The garbled text is called mojibake, and the skill gives `Ã©` and `â€™` as examples. It classes mojibake as an encoding issue, together with non-printing characters.

The hash codes belong to the errors category. The skill tells Claude to look for four spreadsheet error values:

- `#REF!`
- `#N/A`
- `#VALUE!`
- `#DIV/0!`

Both categories are checked in the detection step, before Claude proposes any fix. The skill also cites encoding or mojibake repair as a case where no sensible formula equivalent exists.